**Troubleshooting audit document prep in Claude Cowork**

The entries below apply to organizing compliance audit documents with Claude Cowork in the Claude desktop app.

**Documents aren't sorted against the audit's categories.** Check whether the prompt named the audit scope or control framework. Claude needs one of them to categorize documents against. Once it has that, it can categorize the files, rename them to match, and flag gaps in the documentation.

**Categorization could be more accurate.** Look for material you already have: a control matrix, an audit checklist, or a framework mapping. Put it in the audit folder. Claude uses such a file as a guide and categorizes documents more accurately with it.

**Random scans and downloads were left out.** It is tempting to share only the polished files, but a "to be organized" folder is exactly the place to start. Claude can make sense of poorly named files from their content, so point it at the mess as well.

**You wanted to review the approach before Claude acted.** Say so in the prompt. Ask Claude to share its plan and wait for your OK.

**Change or incident evidence isn't in the folder at all.** Those records may live in Jira, ServiceNow, or another web tool. Claude in Chrome lets Claude read them directly from the browser. A request like this one covers change management:

```
I have Jira open with our change management tickets. Pull the last
6 months of change requests and create a summary document showing
we follow our change management procedure.
```